# Worked Example: A Long Session in Claude Code 0.2.53

This example follows a developer using Claude Code, Anthropic's terminal coding tool, at version 0.2.53. Each step uses a feature added in that release or shortly before it.

**Step 1: sharing a web page.** The developer has a documentation page that describes the change to be made and pastes its URL into the prompt. The web fetch tool, new in 0.2.53, let Claude view URLs that the user pasted in.

**Step 2: asking for a plan.** Before any edits, the developer includes the words 'think harder' in the request. Since 0.2.44, saying 'think', 'think harder' or 'ultrathink' was the way to ask Claude to make a plan with thinking mode.

**Step 3: naming a file.** Partway through typing a folder name, the developer presses Tab. Auto-completion of file and folder names on that key had been added in 0.2.47.

**Step 4: accepting edits.** Satisfied with the plan, the developer presses Shift + Tab, the 0.2.47 toggle for auto-accepting file edits. Because it was a toggle, the same shortcut turned the setting off again.

**Step 5: continuing to work.** The conversation grows long. Version 0.2.47 had also introduced automatic conversation compaction, which the changelog describes as being "for infinite conversation length". A developer who wanted to switch it on or off did so with `/config`.